On a laptop at her kitchen table, a developer is prototyping a tool that converts knitting patterns between sizes with Claude. Nothing is deployed yet, and she wants her test scripts to prove who she is with the least setup.

Anthropic advises choosing a Claude API authentication method by where the code runs. Her code runs on her own computer, so the method that fits is signing in with the CLI:

```bash
ant auth login
```

The same route covers her hand-built experiments. CLI sign-in can also yield an access token, the credential that a direct HTTP request to `https://api.anthropic.com` carries as `Authorization: Bearer <token>`. An access token does not go in the `x-api-key` header. If the converter later moves to CI or to a server with an identity provider, the recommended method changes to Workload Identity Federation.